# Design note: where Claude Tag settings take effect after leaving the earlier Claude in Slack app

An organization that moves from the earlier Claude in Slack app to Claude Tag has to decide where each setting belongs. Three points shape that plan.

**Version comes before bundles.** Bundles, which admins attach to shape what Claude can reach, apply only where the **New** version answers. A channel still on Legacy gains nothing from them. Move such a channel by opening its page under **Claude's access > Channels**, going to the **Advanced** tab, and setting **Claude Tag version** to **New**.

**Group DMs draw on higher-level pages.** A group DM, meaning a Slack direct message among several people, has no scope of its own. An admin can't attach a bundle to a single group DM or switch Claude off in just one. The bundles, instructions, and repositories on the workspace's page and on the **Slack** page are what Claude works with there, and every group DM in the workspace is treated together. Content placed on those pages should suit group DMs too.

**The guest setting matters in more than one place.** Once a channel is on **New**, the guest setting decides whether Claude answers in guest channels and in Slack Connect channels. In a workspace outside Enterprise Grid, the **How should Claude work in channels with guests** value on the workspace's page or the **Slack** page also governs any group DM that includes a Slack guest:

| Value | Claude in a group DM with a guest |
| :- | :- |
| **Restrict** (default) | Posts its guest notice instead of an answer |
| **Channel only** | Runs with channel-only access |
| **Full access** | Answers |